**I started a Ralph loop in Claude Code and it's going nowhere useful. How do I call it off?**

Use the Ralph Loop plugin's cancel command, which takes no arguments in its documented usage:

```
/cancel-ralph
```

It cancels an active Ralph loop, the repeating run started with `/ralph-loop`, in three steps. First it checks whether an active loop state file exists. It then removes that file, `.claude/.ralph-loop.local.md`. Finally it reports the cancellation along with the iteration count, so you can see how many passes the loop had made.